The Slop Test, a reference file of the outreach-composer skill in Anthropic's small-business plugin, opens with four fast checks that Claude applies to an outreach draft. First, would the owner say this sentence out loud? Second, could the message go to a different company with two words changed? Third, does it open with a compliment about the prospect's business? Fourth, does it contain a phrase the owner has never used?